Cox Communications was building what Head of AI Eric Pace called its "most ambitious piece" at the time of Anthropic's June 25, 2026 Q&A. He described it as an agentic system that can take a whole sales segment from the first signal to a closed order. It was being built on top of the multi-agent systems Cox already had in production for its business-to-business marketing and sales funnel, all of which are backed by Claude through Amazon Bedrock.